"Claude Code in an Hour: A Developer's Intro" is an Anthropic webinar, offered on demand, that covers how Claude Code went from autocomplete to autonomous agent and what that shift means for a developer's daily workflow. The session also deals with setup. Attendees learn how to get Claude Code installed and running in minutes and how to give it the right context from day one.